**List Memory Stores (Amazon Bedrock): URL and authentication**

The beta List Memory Stores endpoint of the Claude API on Amazon Bedrock is served at a region-specific URL:

```
https://bedrock.$AWS_REGION.amazonaws.com/anthropic/v1/memory_stores
```

Anthropic's documented example authenticates with AWS Signature Version 4 (SigV4), using the signing string `aws:amz:$AWS_REGION:bedrock`. Three credentials go into that example: the AWS access key ID, the secret access key, and a session token sent in the `x-amz-security-token` header.

```bash
--aws-sigv4 "aws:amz:$AWS_REGION:bedrock" \
--user "$AWS_ACCESS_KEY_ID:$AWS_SECRET_ACCESS_KEY" \
-H "x-amz-security-token: $AWS_SESSION_TOKEN"
```